Thinking blocks are content blocks of type `thinking` that Claude Sonnet 5.6 can include in a Messages API response. Sending them back in a later request places a constraint on the conversation: whatever comes before those blocks has to match what was there originally. If the code trims, rewords or otherwise modifies an earlier turn and then resends the thinking blocks that followed it, the request to `claude-sonnet-5-6` can fail with a 400 error.